**Beta headers and the fallback credit match check**

The fallback credit match check compares a retry with the refused Claude request whose token it redeems (beta `fallback-credit-2026-07-01`). Betas count in that comparison. One that appears on only one of the two requests can fail the match, and the error message is the same one that a body difference produces. Send identical betas on the refused request and on the retry. Removed thinking blocks are another thing to look for, so confirm that your code left them in place.